**Q: Auto mode in Claude Code blocks `rm -rf "$BUILD_DIR"`. How do I get past it?**

The auto mode classifier model blocks a recursive forced delete, such as `rm -rf "$VAR"` or `Remove-Item -Recurse -Force $dir`, when the target is a shell variable that isn't assigned in the conversation it sees. A glob rooted at such a variable is blocked too. Without the assignment, it can't tell what would be deleted.

Either name the exact path being deleted, or have Claude re-run the command with the resolved literal path written in. Deletes with a target the classifier can resolve aren't affected by this rule.

Two cases differ. A glob directly under the variable, `rm -rf "$VAR"/*`, is a critical path. Claude Code denies outright a `Remove-Item` whose target is a bare `*` or ends in `/*` or `\*`.